**We distribute a Claude Code plugin with an `archive` source, so there's no commit to go by. What version does it get if we don't set one?**

It gets a SHA-256 digest cut to 12 characters. This fallback applies only when the plugin's manifest and its marketplace entry both lack a `version` field. Which digest Claude Code uses depends on the entry. If the marketplace entry has a `sha256` pin, that pin supplies the digest. With no pin, Claude Code uses the digest of the file it downloaded. The resulting value is what Claude Code compares to detect an update, and it also names the plugin's cache directory.